**Finding out why Google refused Claude's token**

*Q: Claude says the request through our Claude Tag Google Cloud identity connection was refused, but gives no reason. I also see no Security Token Service log entry. So Claude never sent a token?*

You can't conclude that. Google doesn't log every refused exchange, so a missing entry doesn't mean that no token was sent.

The Security Token Service audit log is still the place to look. Its entry records the token exchange, in which Claude's short-lived identity token is traded at your workload identity pool. When Google refuses the exchange, that entry can show the reason, which Claude's own error doesn't show. Check also that Data Access audit logs were enabled for the Security Token Service API before the attempt, because Google keeps them off by default.